A restaurant-booking assistant checks tables through tools, then ends with a plain confirmation message. For that final turn, the developer writes "please don't look anything else up" in the prompt and would prefer a real switch.

The Messages API of the Claude API has one. The `tool_choice` parameter has a `none` option, added on February 27, 2025, that prevents Claude from calling any tools. Using it on the closing request keeps the assistant from starting another lookup.

A second change from that date helps with conversation history. A request that includes `tool_use` blocks (Claude's tool calls) and `tool_result` blocks (their outputs) is no longer required to provide any `tools`. The developer can send the earlier availability checks as context without resending the tool definitions.